# Troubleshooting: a message has no Deltas view

**Applies to:** the Claude Console session viewer for Claude Managed Agents (beta), which Developers and Admins can access.

**What you see.** You select a message in the Inspector's Events tab and get its JSON, but no Deltas view is offered, although you have seen one on other messages.

**Explanation.** The Deltas view displays a message's event deltas, and it comes with a condition: the message streamed while the page was open. A message from a run that ended before you opened the session doesn't meet that condition.

**What you can read instead.**

- *The Events tab* holds every raw event on the current thread, in the order the server sent it. Selecting any event shows its JSON. If the event you want is missing from a multiagent session, confirm that you are looking at the right thread.
- *The transcript* arranges the same session as a conversation grouped by model request. It includes thinking, tool calls with their inputs and results, and message text as it streams. You can filter its events, and copy or download them as JSON.

**For the next run.** Have the session's page open while the agent is producing the message that you want to study, then select that message in the Events tab.

**If you work from a shell.** The `ant` CLI offers this command:

```
ant beta:sessions connect
```

It can open the same viewer that the Console provides, or follow the session in your terminal.